An internal wiki assistant at a logistics company has a custom lookup tool that returns three matching pages. After the developer adds a friendly line, "Found 3 matches", at the top of the tool's output, requests to the Claude API start failing with a validation error.

The cause is a rule for `tool_result` content, the array that carries a tool's output back to Claude. The three pages are sent as `search_result` blocks, which hold citable text with a `source` and `title`. Once any block in a `tool_result` content array is a `search_result`, every block in that array has to be one too. The extra plain `text` block breaks the rule, and so would any other block type.

Removing the summary line from the top level of the tool result fixes the error. Ordinary user messages are looser and do allow `search_result` blocks beside other block types.